Downloadable spreadsheets, CSVs and reports, visualizations, and complex workflows of several steps are the things Anthropic listed on November 5, 2025 as additions beyond the Claude.ai analysis tool, the JavaScript feature launched in October 2024. Anthropic said these come on top of all the analysis that the older tool could perform. The capability credited with them, and described as replacing the analysis tool, is code execution.